Suppose only one group in a Claude Enterprise organization should see a particular skill. The switch that allows members to create and use skills can't do this, since it covers the entire organization and doesn't attach to a group. Distribution can be scoped to a group, however: the skill goes into a plugin, and that plugin is then assigned to the chosen group.